**`bound to a different conversation` versus `thinking_mismatch_allowed`**

`bound to a different conversation` in a 400 error and `thinking_mismatch_allowed` entries in a 200 response are the two conclusive results of a deliberately failed prefix check on the Claude API. The test changes `system` before a thinking block from a model such as Claude Haiku 5.5, sends the beta header `thinking-binding-controls-2026-08-01`, and leaves `prefix_mismatch_behavior` unset. The first result means the request got the error. The second, found in `input_transformations`, means no error occurred and the failing blocks reached Claude. Each describes that request alone, so code should handle both cases.